An office-automation bot has grown to cover email, calendars, expenses and room booking, and every Claude API request carries all of its tool definitions plus procedures for each department. A typical request uses only one or two of them. The unused text still costs time, because uncached input tokens add to time to first token.

Two Claude Platform features defer this content. Tool search keeps deferred tool definitions out of the model's context until the model loads the ones it needs. Skills do the same for instructions, so the expense procedure can stay out of a room-booking request. Deferral can add a call, and the model may spend turns fetching what it used to read inline, so an eval decides whether to keep it. The switch edits `system` or `tools` and should happen between conversations.